**`claude-agent-sdk` 0.2.124 and batch scripts**

`claude-agent-sdk` 0.2.124 is the version boundary for how the Python Claude Agent SDK handles Windows batch scripts. Before that version, the SDK spawned batch scripts through `cmd.exe` without any check that refused `.bat` and `.cmd` files. From 0.2.124 on, a Claude Code CLI path that is a batch script makes connecting fail with a `CLIConnectionError` reading `Refusing to execute batch script`.